An online tutoring service runs its homework helper on the Claude API. Exam season is three weeks away, evening traffic already draws occasional 429 errors, and the monthly bill is nearing the most the organization is allowed to spend.

Both ceilings are raised from the same place. In the Claude Console, the developer opens the **Rate limits** page at `platform.claude.com/spending/rate-limits` and selects **Request tier increase**. That button covers higher rate limits, which cap API use over a period of time, and a higher monthly spend cap, which is the most an organization can spend on the API each calendar month.

Anthropic support can also raise limits. If exams started tomorrow and the need were urgent, the developer would contact Anthropic support at `support.claude.com`. Claude Platform on AWS uses a differently named button, **Request higher limits**.